# Worked example: reading a Claude for Excel turn with six attachments

An analyst in a Claude Enterprise organization uses Claude for Excel, with audit telemetry routed to the company's own OpenTelemetry collector and the default attribute size cap. She writes a 5,200-character prompt and attaches six files, with these MIME types:

1. a PDF, `application/pdf`
2. an .xlsx workbook, whose type contains `spreadsheet`
3. a CSV, `text/csv`
4. a chart, `image/png`
5. an older workbook, `application/vnd.ms-excel`
6. an older Word file, `application/msword`

The turn's root span, `agent.query` (SpanKind `INTERNAL`, one per turn), does not reach the collector until the turn ends. Its attachment summary then reads:

| Attribute | Value |
| - | - |
| `file.upload.count` | 6 |
| `file.upload.image_count` | 1 |
| `file.upload.document_count` | 3 |
| `file.upload.other_count` | 2 |
| `file.upload.total_bytes` | total bytes uploaded |

Only the chart matches `image/*`. Files 1 to 3 are documents, a category covering `application/pdf`, `application/json`, `application/xml`, every `text/*` type, and any type containing `document`, `spreadsheet`, or `presentation`, as .docx, .xlsx, and .pptx types do. Files 5 and 6 match none of those rules and fall under "other".

The prompt exceeds the 4,000-character default, so `user.message` holds a shortened copy ending in `…[truncated]`, while `user.message_chars` reads 5200. The `otlp_attr_max_chars` configuration key changes the cap, clamped between 256 and 32,000. Along with `user.message`, the other attribute on this span that carries user-generated content is `document.url`, the address of the workbook she has open.